The self-hosted Agent Proxy, which adds saved credentials to the requests of Claude Code cloud sessions running in your network, sends data to Anthropic. When sessions go through it, Anthropic also receives the proxy's checks and the GitHub traffic that the proxy relays. That data can include secrets your sessions send, such as cookies, API keys in headers and query-string tokens. The Agent Proxy is in public beta and needs Claude Tag; self-hosted environments are in public beta on Team and Enterprise plans, off by default.